**Review comments on a pull request: "Bump model to Claude Sonnet 5.5"**

The pull request changes one string in a service that calls the Claude API, replacing Claude Sonnet 5 with `claude-sonnet-5-5`. These settings are left untouched:

```python
MODEL = "claude-sonnet-5-5"
THINKING = {"type": "disabled"}
TOOL_CHOICE_TYPE = "any"
COMPUTER_TOOL = "computer_20251124"
```

The service also uses the advisor tool with Claude Opus 4.7 as the advisor model.

**`MODEL`: approved.** Claude Sonnet 5.5 launched on September 28, 2026, on the Claude API, Claude in Amazon Bedrock, Claude Platform on AWS, Claude Models on Google Cloud (Google managed), and Claude in Microsoft Foundry.

**`THINKING`: change requested.** At launch, turning off up-front thinking on Claude Sonnet 5.5 called for a different value, used at `high` effort or below:

```python
THINKING = {"type": "between_tools"}
```

Please also check how stored history is replayed, since Claude Sonnet 5.5 tied thinking blocks to the model and the conversation.

**`TOOL_CHOICE_TYPE`: blocking.** The `tool_choice` types `any` and `tool` force tool use, and Claude Sonnet 5.5 answered both with a 400 error. Switching from `any` to `tool` therefore fixes nothing.

**`COMPUTER_TOOL`: blocking.** Claude Sonnet 5.5 did not accept this earlier computer use tool on the Claude API, where this service runs, or on Claude Models on Google Cloud (Google managed).

**Advisor: blocking.** With Claude Sonnet 5.5, the advisor tool rejected Claude Opus 4.7. It also rejected Claude Opus 4.8 and Claude Sonnet 5, so neither of those works as the replacement.